`GET /v1/skills/{id}` is the Get Skill operation of the Claude Platform Skills API. It retrieves one skill, chosen by the ID placed in the `{id}` segment of the path. For a skill whose ID is `skill_abc123`, the request line reads:

```
GET /v1/skills/skill_abc123
```

The `DELETE` method on this same path deletes the skill. Dropping the ID gives `GET /v1/skills`, which lists skills.